A newsletter platform drafts subject lines from a Ruby web app, summarizes articles in a Python job, previews issues in a TypeScript front-end service and batches sends in a Rust worker. All four call Claude with a long style guide, and the lead engineer wants one wiki entry on how to see how much of it gets reused.

One entry is enough. In the Claude SDKs for Python, TypeScript, Ruby and Rust, the number of tokens served from the prompt cache on a request is reached the same way:

```
response.usage.cache_read_input_tokens
```

Each service can log that value after a call. If it stays at zero across repeated requests with identical prefixes, a silent invalidator is changing the prompt bytes. The entry should note that the PHP, Go, C# and Java SDKs spell the accessor differently.